The report-builder skill in Anthropic's small-business plugin sets a fixed lookup order for finding a report definition the owner has already built. Claude is told to start with `saved_reports.md`, the skill's own reference file of saved definitions. Next comes `report-definitions.md` in the working directory, which is where a definition gets written when the skill's file can't be modified. The last place to check is anything the owner attached.